**`zoom` and the `region` array**

`zoom` returns a cropped, upscaled `image` of part of the page, for a closer look at small text or controls. Its `region` is written `[x0, y0, x1, y1]` in viewport pixels:

```json
{ "region": [40, 120, 360, 280] }
```

`screenshot` takes no region; it captures the viewport and returns an `image` block. These are the visual inspection members of `browser_toolset_20260801`, the Claude API's browser use tool. Your application produces the images and should check coordinates against its viewport, which the API does not do.